**Q: My understanding is that @claude can run SQL against BigQuery, Redshift and Snowflake through claude-tag-plugins. Correct?**

Yes. The `anthropics/claude-tag-plugins` repository includes a separate data-warehouse plugin for each of the three, and all of them run SQL. What they cover beyond that differs. The `bigquery` plugin also lists datasets and tables, fetches schemas and manages jobs. The `redshift` plugin polls results and lists schemas and tables. The `snowflake` plugin runs SQL statements, polls and fetches results, and covers warehouses. Since each warehouse is an independent plugin for @claude (Claude Tag), a workspace that uses only one of them installs just that one.